A freelance developer maintains the online shop of a small furniture maker. The owner has asked her to add Riskified's fraud detection to the storefront, and she would rather not wire it in entirely by hand. She already writes most of her code with Claude Code, so she looks for a tool that works there.

The Claude marketplace lists a plugin made for this job, called Riskified Beacon Integration. It supplies Riskified developer tools for Claude Code. Its listing says that it "automates beacon fraud-detection integration into merchant storefronts," which matches her task: the furniture maker is the merchant, and the shop is the storefront that needs Riskified's beacon. To get the plugin, she opens its marketplace page and uses the "Add to Claude" link, which opens in a new tab.